`github_app_installation_linked` is a Compliance API activity type meaning that an installation of the Claude GitHub App or the Claude Approvals GitHub App was linked to the organization. An installation is a GitHub organization or user account where the App is installed. Linking lets the organization's Claude Code features act on that GitHub account's repositories through the installation. `github_app_installation_unlinked` records the reverse, after which those features can no longer act on the repositories through it. Both types are returned by `GET /v1/compliance/activities`.